**Q: Why does the ip-legal clearance skill lean toward flagging too much rather than too little?**

The `clearance` skill in the IP Counsel plugin of anthropics/claude-for-legal reasons from which mistake can be undone. It describes under-calling a trademark conflict as a one-way door: a logo on trucks, a product launched, a TM application filed, all with a problem underneath. Over-calling is a two-way door, because the attorney narrows the list in review. The skill therefore tells Claude, "Stay on the two-way door side." The same reasoning backs its mandatory disclaimer that the output is a first pass and not a clearance opinion, which the skill calls the loudest guardrail in the plugin.